**My old notes for Claude Code on Bedrock say to write the slash in the model ARN as `%2F`, and to set `DEBUG=true` for logs. Should I trust them?**

No, both notes predate Claude Code 0.2.125, released on May 21, 2025. That version made a breaking change: a Bedrock ARN (Amazon Resource Name) passed to `ANTHROPIC_MODEL` or `ANTHROPIC_SMALL_FAST_MODEL` should no longer contain an escaped slash. Write a plain `/` wherever your notes have `%2F`, and check both variables if you set both.

Version 0.2.125 also removed `DEBUG=true`. Its replacement for logging all requests was `ANTHROPIC_LOG=debug`, so swap that line in your notes as well.